`disableAllHooks` is one of the Claude Code managed settings keys that keep plugin hooks off hosts in Claude Desktop SSH remote sessions, and its reach includes managed hooks. On the device or host where it is set, it also stops the hooks defined in that machine's managed settings. A second check applies before any hook-blocking key is deployed: new Claude Code managed settings can replace Claude Desktop's policy, including the sandbox, so follow the procedure for adding a key to Claude Code managed settings.